**Connected, signed in, and one tool keeps failing**

A developer's calendar connector shows as connected in Claude, but asking for next week's meetings produces "Unexpected error while invoking tool" followed by the tool's name. He wants to report it and has been hunting through the page for a reference code that he remembers from an earlier sign-in problem.

There isn't one. The `ofid_` reference ID accompanies failed connections and sign-ins on claude.ai. A tool-call failure means Claude's call reached the MCP server and the server returned an error result, so no ID exists for it.

He should first run the same call in MCP Inspector and check his server's logs. If that doesn't reveal the cause, his report on the `anthropics/claude-ai-mcp` GitHub issue tracker should instead include:

* the tool name
* the time of the failure in UTC
* the connector URL